# Reviewer briefing: what a local session transcript shows about instructions

Claude Enterprise organizations can read transcripts of local sessions, meaning sessions run on users' machines in products such as Claude Code and Cowork, through the Compliance API messages endpoint. The transcript is rebuilt from the Claude API calls captured during the session. It holds user prompts, assistant text, tool calls, and the text parts of tool results, each as it was sent except where size truncation applies. URLs, credentials, and personal data pass through unmasked, so handle every transcript as sensitive material.

Instructions reach Claude by several routes, and the transcript treats them differently.

**System prompt.** It is never returned. In its place you normally find one marker message per session, with these fields among others:

```json
{
  "role": "user",
  "provenance": { "type": "synthetic_marker" },
  "content": [
    { "type": "text", "text": "[system prompt content not shown]", "truncated": true }
  ]
}
```

The `user` role here doesn't mean that a person typed the line. A session with no available content has no marker at all.

**Project instruction files.** A file such as `CLAUDE.md` is visible, presented as ordinary user-role content.

**Skills.** Skill content shows up when the client sends it as message content, and nothing sets it apart from other user text. A user-role message may therefore include material the person never typed.

**Tool setup.** Tool definitions and MCP server configuration are outside the transcript, although the calls made to tools are in it.

**Reasoning.** Thinking blocks are excluded in every case.